**Script termination by the server: causes and effect on calls**

Script termination in Claude Managed Agents (beta) with async tools closes all of the script's open calls, those waiting on you included. The server ends a script in cases such as these:

* Your interrupt, or the agent ending the script
* A script that the server can't resume
* The thread's open scripts passing their memory limit
* A rule at the budget cap
* An error that ends scripts
* A stop other than the budget that fails a workflow run's thread